Members of a remote book club complain that they can't tell who is who on the club's video page. The volunteer who maintains the React site wants a name with every face.

The Zoom plugin's complete example for `@zoom/videosdk-react` builds that grid. It gets everyone from `useSessionUsers()`, a hook that gives real-time access to all session participants, and maps them inside `VideoPlayerContainerComponent`:

```tsx
const participants = useSessionUsers();

<VideoPlayerContainerComponent className="video-grid">
  {participants.map(participant => (
    <div key={participant.userId} className="video-tile">
      <VideoPlayerComponent user={participant} />
      <div className="participant-name">{participant.displayName}</div>
    </div>
  ))}
</VideoPlayerContainerComponent>
```

Each person gets a `div` tile keyed by `participant.userId`. The tile holds two things: the video stream, drawn by `VideoPlayerComponent`, and the text of `participant.displayName`. The outer container is required and must wrap all `VideoPlayerComponent` instances. In this example the tiles sit between the container and the players.